To surface how everyday AI tasks might fail, a learner can hand a list of those tasks to Claude, or to any AI assistant, and ask for one way each could go wrong if they aren't paying attention. When the failure modes that come back seem unfamiliar, the learner pushes back, saying the answer doesn't match their experience and describing what actually went wrong. Claude Academy's AI Capabilities and Limitations course sets this up as a step of "Mapping Your Current AI Use".